**Which tools come with an interface?**

Before every demo, Ingrid, a front-end developer, smoke-tests the tools on her team's MCP (Model Context Protocol) server that show an interactive interface. She tracks them in a spreadsheet that goes stale whenever a colleague adds a tool.

The MCP Inspector CLI can produce that list from the live server. A tool with a UI has an MCP App, and the `--app-info` flag probes for one. Combined with `--method tools/list`, its output includes `hasApp` and `toolName` fields, which `jq` filters down to the names she needs:

```bash
mcp-inspector --cli "$URL" --transport http --method tools/list --app-info \
 | jq -r 'select(.hasApp) | .toolName'
```

`$URL` holds the server's HTTP address. Without a global install, the command starts with `npx @modelcontextprotocol/inspector` in place of `mcp-inspector`.